**How to prepare an x64 Linux machine so Claude Cowork can run commands locally**

Claude Cowork is the feature of the Claude Desktop app that takes on multi-step tasks without a terminal, and it is available on Pro, Max, Ultra, Team and Enterprise plans. On Linux (beta), Claude can run commands on your computer only when three things are in place: hardware virtualization (KVM), permission to use it through membership in the KVM group, and QEMU with its supporting packages. The same three apply to Unified Claude, the experience that joins Cowork and chat.

**1. Check hardware virtualization.** KVM is supported on most computers, although firmware sometimes has it turned off. Should Cowork report that virtualization isn't available, enable it in your BIOS or UEFI settings and restart.

**2. Join the KVM group.** This command grants your user permission to use virtualization:

```bash
sudo usermod -aG kvm $USER
```

Log out and back in afterward.

**3. Get QEMU and the supporting packages.** What you do here depends on how Claude Desktop was installed. An install from Anthropic's apt repository with `sudo apt install claude-desktop` pulls the packages in automatically, so nothing is left to do. If you installed the downloaded .deb file directly, add them yourself. The command for x64 is:

```bash
sudo apt install qemu-system-x86 ovmf virtiofsd
```

That package list is specific to x64. An arm64 machine needs a different set.